**A screen-matching script that stopped matching**

Mei writes automation that drives Claude Code in a terminal. Her script watches the screen for the keyboard hint at the bottom of a dialog and then sends a keystroke. After an update it waited forever, although the dialog was plainly visible.

Claude Code 2.1.341 (December 9, 2026) changed key hints in dialogs to lower case, and scripts that look for the old text need updating. A hint now reads like this:

```
enter to confirm
```

The change covers key hints in dialogs generally, and this one is only an example. Mei searches her script for every hint that it matches and replaces each with the lower-case text shown by 2.1.341 or later.